# Which Anthropic Java SDK version does an administration tool need?

A Java tool that manages an organization through the Admin API or reads its reports needs an anthropic-sdk-java release that includes the features it calls. Find each need below and take the highest version among them.

**Version 3.18.0 (2026-12-07)** was the first to cover these needs:
- Listing workspaces with the `user_profile_ids` filter, or recognizing the workspace error `storage_capacity_reached`.
- Reading `plugin_id` in organization skills analytics.
- Working with the additions to beta user profiles: `programs`, `policy_attestations`, `enforcement_status`, `enforcement_actions`, listing filtered by enforcement status, and the list, retrieve and download methods for eligibility lists, which came with typed errors.

**Version 3.19.0 (2026-12-09)** added:
- Connectors, Connector Requests and Connector Request Blocks in the Admin API.
- Reading and replacing the IP allowlist.
- Endpoints for the repositories and plugins of Claude Tag Bundles.

**Version 3.20.0 (2026-12-10)** added:
- Project tags in the Admin API.
- Usage and cost reports filtered and grouped by claude.ai Project or by Project tag.
- `delivery_health.traces` on beta telemetry destinations.

**Version 3.21.0**, released the same day as 3.20.0, added:
- Reporting of spend-limit increases that were approved automatically.
- The `mcp_server_name_invalid` error code.

As an example, a dashboard that replaces the IP allowlist and groups cost by Project tag draws on 3.19.0 and 3.20.0, which makes 3.20.0 its minimum.